**Turning on adaptive thinking**

To enable adaptive thinking in a Claude API request, set:

```text
thinking: {type: "adaptive"}
```

Support covers Claude 4.6 and later models and Claude Mythos Preview. With it on, Claude determines how much reasoning each request needs, deciding both when to think and how much. Anthropic recommends it for agentic work, specifically multistep tool use, complex coding, and long-horizon agent loops.